Rulings from Italy and from the Court of Justice of the EU form the body of case law available to a user who asks what a court held or which decisions bear on a question. Those two are the case-law coverage stated in the Claude marketplace listing for Aptus.AI - NextOS, the plugin that connects an AI assistant to the Aptus.AI legal platform.